**Developer: Reload Window** is a VS Code command, and it is the second half of the first troubleshooting step for the Claude Code VS Code extension. When the extension isn't working, update it in VS Code's Extensions view before anything else. After the update, open the Command Palette and run **Developer: Reload Window**. The Command Palette shortcut is `Cmd+Shift+P` on Mac and `Ctrl+Shift+P` on Windows and Linux.